After a promotion to director at a logistics software company, Tomás notices that nearly everything he reads about AI in engineering concerns the people who write the code. His own week has changed as well, and he wonders whether anyone is talking about that.

The description of the claude.com webinar "AI as an Engineering Leadership Multiplier", dated Oct 8, 2026, makes this argument directly. It says most conversations about AI in engineering focus on how the IC (individual contributor) role is changing, while the engineering leadership role is adapting too. According to the description, today's leaders face four expectations: absorb more context, make higher-quality decisions, stay hands-on, and create clarity across a growing surface area. All four have to be met "within the same finite time."